**To be safe, can I set both `status: "failed"` and `is_error: true` on a tool result? And what happens if I set neither?**

Pick one, because the Claude Messages API does not allow `status` and `is_error` on the same `tool_result` block. Doubling up would add nothing anyway, since `failed` means the same as `is_error: true`.

When `status` is absent, `is_error` decides the outcome. The tool call ends as `failed` if `is_error` is true and as `completed` in any other case, including when both fields are missing. The result below therefore ends its call as `completed`:

```json
{"type": "tool_result", "tool_use_id": "call_1", "content": "42"}
```